A film festival's scheduling agent checks screen availability across many venues at once. Its developer is drawing a diagram of where spending gets stopped and wants to know at which moments a cost limit is actually looked at.

For a Claude Managed Agents (beta) session with async tools, where the agent issues tool calls from short scripts that it writes, the diagram needs two checkpoints. If a session budget is set, the server checks it before each model request, and it checks it again when a script makes a call.

The diagram also needs a caveat: open work can continue at the cap, so the session's list cost can go past the budget. The budget goes in the same request that creates the session with `async_tools` set to `{"type": "enabled"}`, and its amount is in cents ("500" is $5).